`xhigh` and `max` are the effort levels above `high` for adaptive thinking, Claude's per-request decision about whether and how long to reason. At `xhigh`, Claude thinks more readily and more deeply than it does at `high`, which suits long exploration. At `max`, it thinks the most readily and the most deeply, and only `max_tokens` limits the length. Neither level guarantees a thinking block.